`client.beta().agents().create(params)` takes an `AgentCreateParams` value and creates a Claude Managed Agents (beta) agent from Rust. In this example the agent is a coding assistant on `claude-opus-5-6`, and `toolset` is a `BetaManagedAgentsAgentToolset20260401Params` built beforehand. Agents are persistent, so the call belongs in setup and `agent_id` is stored.

```rust
let params = AgentCreateParams::builder()
    .name("Coding Assistant")
    .model("claude-opus-5-6")
    .build()
    .system("You are a helpful coding assistant.")
    .add_tool(toolset);
let agent_id = client.beta().agents().create(params).await?.id;
```